The Helm instructions for Claude Enterprise MCP tunnel maintenance double as the fallback for two other deployment methods: Argo CD and `kubectl apply`, with Kustomize counted under the latter. Wherever one of those tools has no instructions of its own, follow the Helm version of the step. Where the tool does have its own instructions, use those instead.